An IT administrator at a furniture retailer wants Claude to read the company's issue tracker from Slack. His first idea is to lend it an engineer's login, but then nobody could tell the engineer's actions from Claude's.

Claude Tag, available on Team and Enterprise plans, puts Claude in Slack channels and handles this through agent identity: Claude gets its own accounts in the services it connects to. That design has consequences for audit logs and for access, which the page "How agent identity works" explains.

He connects the tracker with Claude's own account, using **Add** on the **Claude's connectors** tab at `claude.ai/admin-settings/claude-tag`. Then, in a new Slack thread, he asks:

```text
@Claude pull the five most recent issues from our issue tracker and post them here
```

The check passes when data comes back and the request appears in the tracker's audit log under Claude's account.